**Semantic search over a Pinecone index with Voyage embeddings**

Retrieval-augmented generation (RAG) gives Claude information fetched from a database so it can answer a question. The Claude Cookbook recipe "Retrieval-augmented generation using Pinecone," published February 18, 2024 and written in Python for the older claude-2.1 model, builds the retrieval half from two services. Voyage AI converts text into embeddings, which are numeric vectors. Pinecone, a vector database, stores those vectors and searches them.

Once an index named `amazon-products` has been filled with embedded Amazon product descriptions, a search takes two steps. A natural language question is embedded with Voyage, and that embedding is sent to the index, which returns product descriptions that are semantically similar to the question.

```python
import voyageai

vo = voyageai.Client(api_key=VOYAGE_API_KEY)

question_embed = vo.embed([USER_QUESTION], model="voyage-2", input_type="query")
results = index.query(vector=question_embed.embeddings, top_k=5, include_metadata=True)
```

Here `index` is the connected Pinecone index, obtained with `pc.Index(index_name)`. Both sides of the search use the voyage-2 model, and they differ in one argument. The question is embedded with `input_type="query"`, while the product descriptions were embedded with `input_type="document"` before upload.

The `index.query` call takes three arguments. `vector` receives the `.embeddings` attribute of the object that `vo.embed` returned. `top_k=5` asks for five matches. `include_metadata=True` brings back the metadata saved with each vector. During upload the recipe attached a dictionary of the form `{"description": description}` to every embedding, so each match carries a `metadata` dictionary whose `description` field holds the original product text. That text is what the recipe later places in a prompt for Claude.